# SEP-2640 and the Evidence Behind the MCP Skills Extension

The Model Context Protocol (MCP) records design proposals as SEPs. SEP-2640, the Skills Extension, was created on 2026-04-23 and has reached Final status. It describes how an MCP server can serve Agent Skills, where a skill is a directory of files, at minimum a `SKILL.md`, that gives an agent structured workflow instructions. As a Final SEP it is a historical record of the accepted design, and the current MCP specification holds the authoritative requirements.

The proposal adds no new primitive for skills. Each file in a skill directory is exposed through the Resources primitive that MCP already had, conventionally under the `skill://` URI scheme. A different route is cited among its references as the alternative approach: SEP-2076, which treats Agent Skills as a first-class primitive.

SEP-2640 belongs to the Extensions Track, and that classification carries an entry requirement. SEP-2133, the proposal on extensions, requires at least one reference implementation in an official SDK before an Extensions Track SEP is reviewed. One SDK would have met the rule, and SEP-2640 lists three:

| Official MCP SDK | Pull request |
| - | - |
| Python | python-sdk#3485 |
| C# | csharp-sdk#1856 |
| Go | go-sdk#1238 |

Conformance tests accompany these implementations. They appear in conformance#330 and include scenarios for both sides of a connection, client and server, together with a SEP traceability file called `sep-2640.yaml`.